**Standard input/output in MCP**

Standard input/output is the communication method used in the most common Model Context Protocol (MCP) setup. In that arrangement the MCP client and the MCP server, which provides the tools, run on the same machine. For example, your application's server holds the MCP client, and the client talks in both directions over standard input/output with a GitHub MCP server running locally. It is the most common choice, but MCP also allows other methods.